**My agent runs on Claude Opus 5.6 and posts messages through a tool. Whenever a bullet has a code snippet after it, the list breaks in two and the snippet floats on its own. What's going on?**

The snippet isn't indented. When a bullet ends with a quote or a code block, Claude Opus 5.6 can leave that block unindented, and that splits the list. Your setup is the typical case: Anthropic's testing saw this most often when the model wrote messages through a tool. One sentence in the system prompt addresses it:

```text
When a quote or code block belongs to a bullet, indent it under that bullet so the list stays one list.
```

In Anthropic's testing, lists stopped splitting once this text was added.